Checking staking positions in TRES Finance can be done by filtering a Balance State column, and the same report serves portfolio overviews, wallet audits, cost basis reviews and cleanup of unverified tokens. Enabling Time Capsule, which rebuilds balances for a past date, extends it to historical lookups. Alongside Balance State, its key columns include Amount (T), Fiat Value ($), Unit Price ($), Cost Basis ($), Unrealized Gain ($), Reconciliation Status and Is Verified. The TRES Finance report catalog names it Asset Balances.